**Q: Before I wire this into a script, let me confirm: if I delete a chat file through the Claude Compliance API, it's gone for good, right?**

Yes. The delete endpoint of the Claude Compliance API permanently deletes the specific file that you name, and Anthropic's API reference describes it as "a destructive operation that cannot be undone."

```
DELETE /v1/compliance/apps/chats/files/{claude_file_id}
```

This path is the same one that a GET request uses to retrieve the file's metadata, so the HTTP method alone separates a read from a permanent deletion. The call responds with a `FileDeleteResponse` object, whose `claude_file_id` field holds the ID of the file that was deleted.